# Worked example: placing a Claude API call inside your service's trace (C#)

A service called MyService summarizes issues by sending an event to a session through the Anthropic C# SDK's beta sessions API. The team uses OpenTelemetry and wants the Claude API's span (the timed record of the API's work) to appear within the trace of its own operation.

The technique is nesting. When the SDK is called while one of your spans is open, the result has three levels: your span contains the SDK span, and the SDK span contains the API span.

**Step 1: subscribe to both sources.** The tracer provider, which collects spans from named sources and exports them, needs the SDK's source and the service's own. Build it ahead of the first call that should be traced.

```csharp
using var tracerProvider = Sdk.CreateTracerProviderBuilder()
    .AddSource("com.anthropic.sdk.csharp*")
    .AddSource("MyService")
    .AddConsoleExporter()
    .Build();

AnthropicClient client = new();
```

`AddConsoleExporter()` prints each span to the console, so the output can be inspected directly.

**Step 2: open a span and call the SDK inside it.** An `ActivitySource` creates your spans, and `StartActivity` begins one.

```csharp
var source = new ActivitySource("MyService");

using (source.StartActivity("summarize_issues"))
{
    // parameters holds a user.message event.
    await client.Beta.Sessions.Events.Send(session.ID, parameters);
}
```

In this code `session` is an existing session, and `parameters` carries the `user.message` event to send. The string given to `new ActivitySource(...)` is the same string given to `AddSource` in step 1.

**Resulting hierarchy.** `summarize_issues` is the outermost span. Beneath it is the SDK span for the `Events.Send` call, and beneath that is the API span.